**Q: We're moving a matter from `monitored` to `reserved` for the first time. Does the litigation-legal plugin do anything beyond changing the field?**

It does. The `/matter-update` skill in Anthropic's litigation-legal plugin, which logs events against a matter, tells Claude to flag the event as requiring finance / audit-committee notification when two conditions hold. The `materiality` field has to move to `reserved` or `disclosed`, and the matter must not have previously carried a reserve or disclosure. A first move from `monitored` to `reserved`, with no earlier reserve or disclosure, meets both conditions. The flag follows the materiality thresholds kept in `~/.claude/plugins/config/claude-for-legal/litigation-legal/CLAUDE.md`.